**Server timeout as the floor for your client's limit**

The server timeout is one of the points at which the Claude API can pause a turn and return a resumption token under Resumable Messages (beta). It also sets the minimum for a client-side setting. If your client caps the duration of a whole request, make that cap equal to the server timeout or longer, so the client is still waiting when the response arrives. The advice holds for manual resuming and for the SDK's automatic resuming alike.